**Keeping a required sandbox and Claude's simulator tools together**

An administrator wants the sandbox mandatory but also wants Claude Code Desktop on macOS to build and run apps in the iOS Simulator pane (public beta). From Claude Desktop v5.1231.0, setting `sandbox.enabled: true` and `sandbox.allowUnsandboxedCommands: false` disables Claude's simulator tools. One extra key restores them, at a cost: build scripts and apps started through those tools execute on the Mac unsandboxed. Since claude.ai (server-managed settings) and the Mac are checked independently, every location holding both `sandbox` keys needs `allowMobileSimulatorToolsOutsideSandbox` set to `true`.